**Q: Surely Protenix alone separates PD-L1 non-binders just as cleanly as Binder Gauntlet's full screen? And do antibody-shaped decoys fool it?**

No on both counts. In the Binder Gauntlet PD-L1 back-test, Protenix on its own was the noisiest program on negatives, with best-seed ipSAE interface-confidence scores of 0.44, 0.42 and 0.33. The back-tests page credits the clean separation to the mean of three programs (ESMFold2 fast, ESMFold2 full with alignment, Protenix with alignment), not to any single one. On that mean, the two antibody-format negatives, a single domain of caplacizumab and the single-chain Fv (linked antibody variable regions) brolucizumab, scored 0.01 and 0.15, like the other negatives. Antibody format alone therefore did not produce false positives. Both proteins are presumed, unassayed non-binders.